**Q: Am I right that the session ID for a Zoom RTMS connection comes from the webhook, not from the meeting details call?**

Yes. According to the Zoom plugin's guide "Retrieve Meeting Details and Subscribe to Events" (anthropics/knowledge-work-plugins), the `meeting.rtms_started` webhook carries both `rtmsSessionID` and `meetingUUID`. RTMS is Zoom's real-time media WebSocket. The sample handler at `POST /webhooks/zoom` reads the two values from `payload.object`, passes them to `connectToRTMS(rtmsSessionID, meetingUUID)`, which opens the WebSocket, and replies with HTTP 200:

```javascript
app.post('/webhooks/zoom', (req, res) => {
  const { event, payload } = req.body;
  
  if (event === 'meeting.rtms_started') {
    const { rtmsSessionID, meetingUUID } = payload.object;
    
    // Step 3: Connect to RTMS
    connectToRTMS(rtmsSessionID, meetingUUID);
  }
  
  res.status(200).send();
});
```

The 200 response sits outside the `if` block, so the handler sends it for other events too.